Archiving an MCP tunnel on Claude Platform (research preview) has two effects: the tunnel token is invalidated and the tunnel's domain is detached. An operator can archive from the **MCP tunnels** list in the Claude Console, or do it over the API instead. The action is part of both breach response and normal teardown.